**What does `type` `inline` mean on a thread's `agent` field? I never created an agent like that.**

You didn't; the workflow did. In Claude Managed Agents (beta), a workflow is a program your agent writes to run other agents, and it can define agents of its own. These are inline agents. A thread running one shows `type` `inline` in `agent` and has no `id` or `version`.

The inline agent's system prompt is the one the workflow wrote, not the system prompt of the session agent (the agent the session runs). Its name and description come from the workflow too. When the workflow supplies no name, the server assigns one.